When the Anthropic Terraform provider reads a Claude Managed Agents agent, the `anthropic-beta` header draws on up to three sources. The value `managed-agents-2026-04-01` goes out every time, and the `betas` configured on the provider go out too. Further values for one lookup can be listed as strings in the optional `betas` argument of the `anthropic_beta_agent` data source.

```hcl
data "anthropic_beta_agent" "lookup" {
  agent_id = var.agent_id
  betas    = var.additional_betas
}
```